**Design note: sequencing a ZDR rollout across organizations**

This note plans a rollout for a platform that will offer zero data retention (ZDR) to its own customers (end customers) from two organizations, one on Claude Platform on AWS and one on Claude Models on Google Cloud (Anthropic managed).

**Deadline.** The eligibility steps have to be finished before any end customer is offered ZDR on the models that Anthropic's check covers. If Anthropic has given us a later date for a particular model, that date becomes the deadline for that model. The Platform Zero Data Retention terms might need accepting earlier than that, so they get their own line in the schedule.

**Order.** Eligible traffic is separated from other traffic in both organizations before we accept in either. Early acceptance can extend ZDR to ineligible end customers, and accepting in one linked organization can switch it on in the others. If the organizations aren't linked, each needs its own acceptance.

**Portal access.** For AWS, an admin signs in to the Claude Console from AWS with the **Admin** role. For Google Cloud, the admin opens the Claude Console from Google Cloud. Both then click **Open Verification Portal** on the Grants or Programs page.

**Stop conditions.** We ask the account team before continuing if the portal offers to link organizations, since we can't reverse a link ourselves. We also ask if we accepted ZDR terms earlier or have only non-promptable offerings, because these terms might be unnecessary.

**Credentials.** Engineers use CLI sign-in on their own machines. A workload that runs the check uses a Workload Identity Federation token scoped `workspace:developer`. Both credentials need the developer role or higher.